Personal keys, service account keys and workspace keys can be sorted during an audit by reading one field of each Claude Admin API key record. If the record names a `user_...` ID, the key is personal. If it names an `svac_...` ID, it belongs to a service account. If it names no identity at all, it is a workspace key. The field holding this information is `principal`:

| Key type | `principal` value |
| --- | --- |
| Personal | `{"type": "user_actor", "user_id": "user_..."}` |
| Service account | `{"type": "service_account_actor", "service_account_id": "svac_..."}` |
| Workspace | `null` |